Work that matters deserves three details in the request to Claude: the format it should take, the tone it should have, and an example of what good looks like. This holds for any such task, even one that has never been packaged for reuse. The same trio goes into describing Claude Skills, and the habit extends beyond them.